Friday is go-live for the first unapproved client of a wedding-speech writing service. The developer has created the client's profile, left it unmarked, and pointed it at the ordinary workspace. One question remains on the launch checklist: could Anthropic still turn these calls away?

It can. On Claude Platform, a customer without Enterprise Frontier Safeguards (EFS) is served with an unmarked user profile through the workspace without EFS. When Access Transparency is on for that workspace, or for the whole organization, Anthropic can refuse the requests because the user profile isn't approved.

The developer should check Access Transparency at both levels before any traffic flows. If it's on at either one, the next step is to ask the company's Anthropic account team how to serve these customers, and to do so before sending requests. Switching to the workspace with EFS on is never allowed as a workaround.